A compliance manager at a software company has a several-hundred-page final rule on her desk and a meeting with product leads next week. They will ask three things: what is different now, does it affect us, and what is due when.

Claude Cowork handles this kind of regulatory and compliance analysis. Claude reads the new regulation alongside the company's product descriptions and current policies, then drafts a compliance brief, also called an applicability brief. The brief sets out what changed from the prior rule, which provisions apply to the company and why, and for each one the action required and its deadline. She puts the three sets of documents in a folder, adds that folder in the Claude desktop app, and asks for the brief to be saved there for the product and compliance leads.